**The Summary tab's auto-hide condition**

The Summary tab in the full viewer of an eval hill-climbing report appears only once there is a second variant to compare. With a single variant of the Claude-powered app on disk, meaning the flow directory has just `baseline/` or no `_state.json` yet, the tab auto-hides and the viewer offers Evals and Transcripts alone. This does not block an early look: the report builder, full or lite, can be run on the flow directory right after the baseline.